Reading the imports of a Java file reveals which Claude API client path it is written for. Take the memory tool, a non-beta feature: `MemoryTool20250818` comes from `com.anthropic.models.messages`, and that package pairs with `client.messages()`. The MCP connector, a beta feature, uses `BetaMcpToolset` from `com.anthropic.models.beta.messages`, and in the Java SDK that package pairs with `client.beta().messages()`.

```java
import com.anthropic.models.messages.MemoryTool20250818;     // client.messages()
import com.anthropic.models.beta.messages.BetaMcpToolset;    // client.beta().messages()
```